After a week away, Luis, who owns a dog grooming salon, opens GoHighLevel to a long column of unread threads. Many are finished, but a few customers still expect a reply, and he does not want those buried when he clears the rest.

The `tidy-inbox` skill, part of MakeBox's Conversations & SMS for GoHighLevel plugin for Claude, is designed around that concern. It marks GoHighLevel conversations as read or unread and stars or unstars them, for one conversation or many at once. Changes are made after approval, and the skill does this without hiding messages that still need an answer. A request such as "mark as read" is one its description lists. Luis can ask Claude to mark the finished threads as read and approve the change.